**Q: Unbounce Landing Page Builder plugin for Claude: it's just a connector, right?**

No, the connector is only one part. The Unbounce Landing Page Builder plugin includes a connector named Unbounce, which connects to mcp.unbounce.com, and it also comes with four skills:

- `mcp-ai-builder-authoring`, on how to build or edit an Unbounce AI Builder v1 page.
- `mcp-feedback`, for recording a user's feedback about the Unbounce MCP tools.
- `mcp-modernize`, for rewriting an imported Unbounce Classic page variant as responsive HTML.
- `mcp-page-authoring`, with best practices for authoring a Classic Unbounce landing page from HTML/CSS/JS.

The full contents are therefore one connector and four skills.